**Keeping `/notes_backup/` out of a `/notes` listing**

*I've worked with prefix filters for years and usually just pass the bare folder name. My Claude Managed Agents memory store has both `/notes/` and `/notes_backup/`. How should I write the filter to get only the first?*

End the prefix with a slash. Memory stores (public beta) address each memory, a small text file, by its path, and the `path_prefix` parameter of `memories.list` scopes a listing to part of that path space. With the trailing slash, `"/notes/"` matches `/notes/a.md` and does not match `/notes_backup/old.md`. In Python:

```python
for m in client.beta.memory_stores.memories.list(store.id, path_prefix="/notes/"):
    print(m.path)
```

The results can include directory-like `memory_prefix` entries as well as `memory` entries. Both kinds have a `path`, so this loop handles either.